An admin tracing why a Claude Enterprise member has a particular usage credit limit needs to know which level of the hierarchy supplied it and which configured limit sits at that level. If the level matches the member's own `scope`, a per-user override is in place. The configured limit can be retrieved with `GET /v1/organizations/spend_limits/{spend_limit_id}`, which requires the `read:spend_limits` scope. The member's SpendSummary row in the Claude Enterprise Admin API, which is in public beta for Enterprise plans with usage credits enabled, gives the level in `source` and the ID to look up in `spend_limit_id`.